Dojo Tutor is a tutoring product from the education company ClassDojo that uses Claude in two ways, according to Anthropic's case study. First, Claude helps tutors prepare by analyzing previous sessions and creating custom lesson plans. Second, it generates highlight reels from tutoring sessions so that families can see their children's progress.